**Q: Our Claude Enterprise MCP tunnel was deployed with Kustomize under a custom name. Which removal commands apply to us?**

Follow the Helm instructions. Installs made with Argo CD or `kubectl apply`, Kustomize included, use the Helm steps anywhere no tool-specific instruction exists.

The Helm commands assume `values.yaml` and the install name `mcp-tunnel`. Because your install has a different name, put that name wherever `mcp-tunnel` appears in the install's steps and commands, and do the same in any related procedure you're sent to.

If you also have a Docker Compose install, its rule is about location: run its commands from that install's deployment directory. These conventions hold throughout the removal unless an individual step says something different.